A hotel chain's concierge bot, served through the Messages API on Amazon Bedrock, summarizes a guest's conversation at the end of each day of their stay. Engineers are weighing a move from Claude Sonnet 5.5 to Claude Sonnet 5.6.

The nightly summary relies on on-demand compaction, in which the app sends the `compaction` parameter with the `compact-2026-09-04` beta and receives a summary block. On Amazon Bedrock's Messages API, this beta supports these models:

- Claude Sonnet 5 and 5.5
- Claude Opus 4.7, 4.8, 5 and 5.5
- Claude Haiku 5.5
- Claude Fable 5 and 5.1
- Claude Mythos 5 and 5.1

Claude Sonnet 5.5 is on the list and Claude Sonnet 5.6 is absent. Amazon Bedrock's `bedrock-runtime`, reached through the InvokeModel API, has a separate list that does include Claude Sonnet 5.6.